Which step is making the run so slow? A developer of a ski-resort lift-ticket app suspects that one tool call is eating most of her agent's time, and she has been timing steps with the clock on her phone.

Attaching to the Claude Managed Agents session with the `ant` CLI (version 1.32.0 or later) removes the guesswork:

```bash
ant beta:sessions connect sesn_011CZkZAtmR3yMPDzynEDxu7
```

The terminal view displays messages and tool calls as they happen, and each call is listed with its duration and its outcome. A status bar reports which of three states the session is in: running, idle, or waiting for her approval. That last state matters for her question, because an apparent delay may be a tool call that is waiting for her to allow or deny it.